**Do all placeholders in the Compliance API Security posture daily check use `attested_at` in their key? Some of my cases have a null attestation.**

Only row 10 placeholders do. A placeholder stands in for what either your SIEM store or the endpoint lacks, and those for rows 9, 11, and 15 of the decision table are keyed on the control alone. Row 9 covers a stored `accepted_risk` with a `null` attestation and a `status` such as `passed`. Row 11 is a `failed` status with a `null` `current_value` where your store lacks the `control_failed` attestation. Row 15 is a most likely cleared attestation.

While such a placeholder is unresolved, flag nothing more for that control. Resolve it when a newer activity arrives, when the attestation shows, or when two runs in a row fit another row.